The limit on phone verification for Claude is three accounts per phone number. A maximum of three Claude accounts can be verified with the same number. If an error states that the phone number is already in use or was used too many times, it means three other Claude accounts have already been verified with that number.